Sam runs regional sales for a furniture maker and has been frustrated by reports in which picking a region changed one chart and left the rest alone. He also wants dollar amounts that are easy to read. Dashboards from the `/build-dashboard` skill, part of the Data Analyst plugin (`data`) in Anthropic's anthropics/knowledge-work-plugins repository, use filter dropdowns that update all charts and tables simultaneously. Every chart is drawn with Chart.js, a JavaScript charting library included via CDN (a content delivery network). Table columns sort, charts show tooltips on hover, and numbers are formatted with commas, as currency or as percentages. The data itself is embedded in the HTML as JavaScript variables, so the page makes no external data fetches. When Sam selects a region, every chart and table changes from figures already in the file.